An empty list of workspaces can mean that the service account in question has been archived. The Claude API reports memberships for active service accounts only, so a request about an archived account that is sent without a `page` pagination cursor succeeds with no entries. That rule applies to the beta endpoint List Workspaces For Service Account (`GET /v1/organizations/service_accounts/{service_account_id}/workspaces`), which lists the workspaces that a service account is a member of.